**Q: Where does scoring go in the Claude Academy eval code? Inside `run_prompt`?**

No, `run_prompt` only merges the test case with the prompt template and returns Claude's output. In the Python pipeline from the course "Building with the Claude API", grading happens one level up, in `run_test_case(test_case)`. That function calls `run_prompt`, grades the result, and returns a dictionary:

```python
def run_test_case(test_case):
    output = run_prompt(test_case)
    # TODO - Grading
    score = 10
    return {"output": output, "test_case": test_case, "score": score}
```

The dictionary keeps Claude's response, the original test case and the score together. In this first version the score of 10 is only a hardcoded placeholder, and the `TODO` comment marks the spot where real grading logic has to go.